Someone who keeps financial data in Digits and wants to track and analyze it with Claude can find a plugin for that job in Claude's marketplace. The listing describes the approach in one sentence: "Turn your Digits financials into a live data feed for Claude." This plugin is named Digits, and its marketplace page is claude.com/marketplace/plugins/digits.